A solo lawyer helping a client name a dog-grooming franchise gets a memo back that lists no similar names, and the client reads it as good news. The lawyer had used `/ip-legal:clearance` from the ip-legal plugin in Anthropic's claude-for-legal repository, but no search tool such as Solve Intelligence, CourtListener or Descrybe was connected, so Claude said so and did the likelihood-of-confusion factor analysis only. For this case, where no similar marks were found but no database search ran, the skill's next step states that a full search is required before adoption, and it names the databases that need to be searched. An empty list here reflects the absence of a search. The skill allows the wording "no similar marks found in the databases searched" only if a real search was run.